**What to send when a deploy failure makes no sense**

All of the output should go to your Anthropic account team if you can't work out why the CloudFormation deploy for your Enterprise Frontier Safeguards (EFS, beta) bucket failed. Before that, for any failure that isn't an `Fn::Select` error, try the stack's **Events** tab in the AWS CloudFormation console or the pair of read-only commands beneath the deploy command in **Create in AWS**. While gathering details, keep one flag off every command: `--debug`, whose output can contain your AWS session token.